# Worked example: matching Sumsub's stated capabilities to its tool names in Claude

The Claude marketplace listing for Sumsub says users can onboard applicants, generate verification links, and pull live data on identities, businesses, transactions, AML (anti-money laundering) screening cases and fraud networks, all in plain language. This exercise takes a series of such requests and finds the tool whose name fits each. The matches rest on the names alone.

**"Onboard this person as an applicant."** The fitting name is `applicant_create_individual`. Had the request been about a company, it would be `applicant_create_company`.

**"Generate a verification link."** This corresponds to `verification_link_create`. With it, all three of the integration's creation tools have appeared.

**"Show me our applicants, then open this one."** Here the pair `applicant_list` and `applicant_get` matches the two halves of the request.

**"What is this applicant's status, and what does the timeline look like?"** Two separate lookup tools fit: `applicant_status_get` and `applicant_timeline_get`.

**"Pull the AML screening case and any fraud networks."** These subjects appear in `applicant_aml_case_get` and `applicant_fraud_network_list`.

**"List the transactions and open one."** Transactions have their own two tools, `transaction_list` and `transaction_get`.

The six requests touch eleven tools: three for creation, six for applicant lookup and two for transactions. Onboarding and link generation line up with the creation tools, while pulling live data lines up with the applicant lookup and transaction tools.